**I found a Claude reference about IAM permissions on Google Cloud. Our request URLs end in `:rawPredict`. Is it meant for us, and what does it contain?**

Its full title answers the first part: "IAM permissions for Claude Models on Google Cloud (Anthropic managed)". The page is named for the offering in which Anthropic operates the Claude API, and it gathers three things for that offering in one place: permissions, roles, and audit log types.

URLs ending in `:rawPredict` or `:streamRawPredict` identify the other offering, Claude Models on Google Cloud (Google managed), where Agent Platform IAM roles grant access. The reference becomes relevant to you if you move to the Anthropic managed offering, whose requests go to `claude.googleapis.com` and whose roles are `roles/claude.admin`, `roles/claude.user` and `roles/claude.viewer`.